# Per-version model mapping in Claude Code: the `modelOverrides` setting

Claude Code has two ways to tell a third-party provider which model ID to use. The family-level environment variables, such as `ANTHROPIC_DEFAULT_OPUS_MODEL`, each set one model ID for a family alias like `opus`. The `modelOverrides` setting works at a finer grain: it maps individual Anthropic model IDs to the provider-specific strings that Claude Code sends to the provider's API. It is the tool to use when several versions in one family need different provider IDs.

Enterprise administrators use the setting for governance, cost allocation, or regional routing. Each model version can point to its own Amazon Bedrock inference profile ARN, Google Cloud's Agent Platform version name, or Microsoft Foundry deployment name.

The setting lives in a settings file. It is an object whose keys are Anthropic model IDs and whose values are provider IDs:

```json
{
  "modelOverrides": {
    "claude-opus-4-7": "arn:aws:bedrock:us-east-2:123456789012:application-inference-profile/opus-prod",
    "claude-opus-4-6": "arn:aws:bedrock:us-east-2:123456789012:application-inference-profile/opus-46-prod",
    "claude-sonnet-4-6": "arn:aws:bedrock:us-east-2:123456789012:application-inference-profile/sonnet-prod"
  }
}
```

Here two Opus versions reach two separate Bedrock profiles, which a single Opus variable cannot express.

Each key has to be an Anthropic model ID as the Models overview lists it. A dated ID needs its date suffix, written exactly as listed. Claude Code ignores keys that it doesn't know.

Once set, the entries replace the built-in model IDs behind the rows of the `/model` picker, so choosing a mapped model sends the configured value. On Amazon Bedrock, an entry also wins over any inference profile that Claude Code discovers automatically at startup. A value already in provider-native form, such as a Bedrock inference profile ARN or a Foundry deployment name, goes to the provider unchanged.